**Where to get the id of a waiting tool call in an Amazon Bedrock session**

A client answering a tool call in a Managed Agents session on Amazon Bedrock (beta) needs that call's id, for `tool_use_id` in a confirmation or `custom_tool_use_id` in a custom tool result. The id belongs to the tool use event itself, such as `agent.custom_tool_use`. A second possible location is the `stop_reason.event_ids` field on a `session.status_idle` event. Waiting for that one is unreliable, since its arrival may be long delayed or may not happen.